**Q: Money's tight and I just want a simple looping clip with nobody talking. Is there a cheaper model that the QuickDesign UGC pipeline would go for?**

There is: `kling-2.1-standard`. The UGC video pipeline in the QuickDesign skill (anthropics/claude-plugins-community) lists it as a deviation from the default `seedance-2.0-r2v` for budget-tight, simple loops that need no voice and no product fidelity. The skill says it is cheaper, but it lacks two features that the pipeline normally relies on. It has no `@Image1` references, the labels that anchor identity and setting to a reference image, and no `audio_urls`, the audio reference that keeps a voice consistent across segments. For that reason the skill limits it to single segments only.